**Agents (Tines)**

Agents is a Tines product launched in late June 2025, described in Anthropic's case study as Tines' latest tier 1 product at the time. It uses Claude Sonnet to enable fully or partially agentic workflows with reasoning and tool use. These agents can handle workflow logic dynamically while the workflow executes, which the case study says reduces complex multi-step processes to single operations.